**`ant beta:worker poll` versus `ant beta:worker run`: which one executes the tools when I bring my own workers to a self-hosted Claude Managed Agents server?**

That depends on the stakes. A lone `ant beta:worker poll` process is for a local experiment and nothing else. It holds the environment key, runs every session's tools in one process, and doesn't clone a session's repositories.

In every other case, start one container for each session and run `ant beta:worker run` inside it. Build that container's image to the custom sandbox image requirements (packages, shell settings, and the two scripts from the release archive), and keep `ANTHROPIC_ENVIRONMENT_KEY` out of it. The server accepts that key for all sessions in the environment, whereas a container needs access to just one, so pass the work item's secret in its place.